Anthropic's Business Associate Agreement (BAA) covers Anthropic's HIPAA-ready commercial services. Examples of these services are the first-party Anthropic API, Claude in Microsoft Foundry, and Claude Enterprise plans. The agreement comes with conditions: a customer of a HIPAA-ready service is subject to certain configuration requirements, and also to limitations on which features and integrations are available. On Claude Enterprise, for instance, a standard plan has no BAA coverage until a Primary Owner takes action, and on the API not every feature is covered.